An AWS customer planning a Claude migration deadline first has to work out whose schedule governs the workload. Where the schedule is set by a partner, a model's status and dates may not match Anthropic's, and the model tables for `bedrock-mantle` and `bedrock-runtime` are the reference: this is Amazon Bedrock. Where the dates can be read directly from Anthropic's model deprecations page, the platform is operated by Anthropic itself, and on AWS that platform is Claude Platform on AWS.